**Q: In an MCP SDK v2 tool, if I put `.default(20)` on a Zod field, callers can omit it and my handler still always gets a value, yes? Also, is `.describe()` worth adding?**

Yes on the default: in v2 of the MCP TypeScript SDK, fields with `.default()` are optional for the caller and always present in the handler's arguments. `.describe()` is worth adding too. Its text becomes the argument's JSON Schema `description`, which Anthropic's mcp-builder guide calls the only documentation the model gets for that argument. This field from the guide's search schema uses both:

```typescript
limit: z.number().int().min(1).max(100).default(20).describe("Maximum number of users to return"),
```